A pull request for a museum's audio-guide script generator is stuck in review. The reviewer wants the dated version of the Claude Haiku 5.5 name, since he remembers Claude Haiku 4.5 having both a short name and a longer one ending in a date.

No dated version exists. `claude-haiku-5-5` is a fixed model ID with no date suffix and no separate alias, so the value in the pull request is already the right one:

```json
{
  "model": "claude-haiku-5-5",
  "max_tokens": 16000,
  "messages": [{ "role": "user", "content": "..." }]
}
```

The same string identifies Claude Haiku 5.5 on the Claude API, Claude Platform on AWS, Microsoft Foundry, and Claude Models on Google Cloud, both Anthropic managed and Google managed. Amazon Bedrock is the exception, because its IDs carry prefixes.